**Repository layout for `ant apply`**

`ant apply`, the Managed Agents sync command in Anthropic's `ant` CLI (2.18.0 or later), works from a tree with one entry per resource. A typical repo:

```
agents/summarizer.md
environments/cloud.yaml
skills/pr-summary/SKILL.md
memory_stores/notes.yaml
vaults/team.yaml
deployments/nightly.md
claude-lock.json
```

The environment file is the environment create body. A skill is a directory with `SKILL.md` at its root rather than a single file. The last entry, which holds resource IDs, is written by `ant apply` and should be committed.